Read-only forever or gone for good: those are the two outcomes available when a developer deliberately cleans up a Claude Managed Agents session. The first keeps the session readable but offers no route back, since unarchiving is not possible. The second is a permanent removal. In the SDK's beta namespace, written TypeScript-style, the read-only outcome comes from the first call below and the removal from the second.

```
client.beta.sessions.archive(sessionId)
client.beta.sessions.delete(sessionId)
```